**Our sandbox images are Go binaries. How do I write the process that starts inside each per-session container for a self-hosted Claude Managed Agents environment, and have it shut down cleanly?**

Use a signal-aware context and hand it to the Go SDK's environment worker. `signal.NotifyContext` gives you a context that is cancelled on an interrupt or SIGTERM. `HandleItem` then services the one work item that was claimed for this container, without polling:

```go
ctx, stop := signal.NotifyContext(ctx, os.Interrupt, syscall.SIGTERM)
defer stop()

environments.NewEnvironmentWorker(client, environments.EnvironmentWorkerOptions{Workdir: "/workspace"}).HandleItem(ctx, environments.HandleItemOptions{})
```

The empty `HandleItemOptions{}` is enough, since the IDs and per-session secret fall back to environment variables such as `ANTHROPIC_WORK_ID` and `ANTHROPIC_WORK_SECRET`. Cancelling the context is the Go way to stop the worker gracefully, and you have to wire it yourself because the worker registers no signal handlers.